Choosing a monitoring API on the Claude Platform starts with the data wanted. An administrator tracking the organization's usage and cost data programmatically would turn to the Usage and Cost API, which shipped on August 18, 2025. Daily aggregated Claude Code metrics, covering productivity, tool usage statistics and cost data, came from a separate API that shipped on September 10, 2025: the Claude Code Analytics API.